**I've heard the math-olympiad skill objects to writing "Obviously" in a proof. True?**

Yes. The presentation guide for Anthropic's math-olympiad skill, `presentation_prompts.md`, lists "Obviously…" together with "It is trivial to see that…" and "A standard argument shows…" under the label "proof by intimidation". The presentation agent, which reworks a proof after it has been verified correct, should flag and fix such phrases. The guide reasons that a step which really is trivial needs only one sentence of justification, and so its instruction is "Write the sentence." The phrase gets replaced by the short argument that it was standing in for.